An engineer at a car-rental company is filling in the rules of an outbound proxy, which allows traffic by HTTP method and path. For the calls that edit the rental assistant and its conversations, he pencils in `PATCH` out of habit and looks for special edit paths.

The Claude Managed Agents API (beta) uses `POST` for these updates, on the very path that `GET` reads from. Two paths cover four operations:

```
GET  /v1/agents/{agent_id}       # GetAgent
POST /v1/agents/{agent_id}       # UpdateAgent
GET  /v1/sessions/{session_id}   # GetSession
POST /v1/sessions/{session_id}   # UpdateSession
```

His rules therefore allow `GET` and `POST` on both paths, and let the `anthropic-beta: managed-agents-2026-04-01` header through. Services that use the Python or TypeScript SDK reach the same endpoints through `retrieve` and `update` on `client.beta.agents` and `client.beta.sessions`. In Go the methods are `Get` and `Update`.